**I'm building an inventory of our Claude Enterprise plugins. What can a Compliance Access Key actually see?**

With the Compliance API on and the `read:compliance_org_data` scope on the key, a Compliance Access Key can use the read side of the Admin API's Plugins API. That gives you four groups of calls:

- **Plugins:** list them, or retrieve a single plugin.
- **Versions:** list the versions of a plugin, retrieve one version, and download that version's files.
- **Installation and sharing:** list a plugin's installation settings and list its shares.
- **Marketplaces:** list the plugin marketplaces, or retrieve a single marketplace.

For an inventory, you could list the plugins first, then fetch versions, installation settings and shares for each. Every call covers one organization, so repeat the pass for each linked organization you want included.